`permissions.disableBypassPermissionsMode` is a Claude Code managed settings key. Giving it the value `"disable"` stops engineers from using `--dangerously-skip-permissions`, the flag that skips permission prompts. On Linux, Claude Code reads managed settings from `/etc/claude-code/managed-settings.json` and applies them at the highest precedence in the settings hierarchy.

```json
{
  "permissions": {
    "disableBypassPermissionsMode": "disable"
  }
}
```

When a dev container's Dockerfile copies this file into place, anyone with write access to the repository can alter or remove that step.